A university system on Claude Enterprise has six campus organizations, some in claude.ai and some in Claude Console, all linked under one parent organization. A developer building a shared events dashboard has drafted six emails asking each campus admin to switch on activity recording.

One request is enough. The Compliance API is enabled at the parent organization level, and that cascades to every linked organization, both claude.ai and Claude Console.

Who does it depends on whether the parent is enrolled in Centralized Management:

- **Not enrolled:** the primary owner enables it on the claude.ai API settings page, `claude.ai/admin-settings/api-access` (**API** under **Organization settings**).
- **Enrolled:** a parent organization owner enables it at `admin.claude.com/api-keys` instead.

The developer deletes the six drafts, checks the enrollment status, and writes to the one person holding the matching role.